With no paging values supplied, Canopy's schema falls back to page 1, a limit of 50 and descending order. A limit may go as low as 1 and no higher than 100, both numbers must be integers, ascending order is requested with 'asc', and a sort field can be named in the optional `sortBy` string. These rules belong to `PaginationSchema`, the Zod object that the Canopy build plan (`prompts/canopy/BUILD_PLAN.md`, in Anthropic's archived `riv2025-long-horizon-coding-agent-demo` repository) defines in `common.ts` for its project management app. Its two numeric fields are:

```typescript
page: z.number().int().min(1).default(1),
limit: z.number().int().min(1).max(100).default(50),
```